**Pulling historical dataset data from Zoom Contact Center**

To retrieve past data on agents, queues, flows or the outbound dialer from Zoom Contact Center, a developer picks one of eight datasets: `queue_performance`, `outbound_dialer_performance`, `flow_performance`, `expert_assist`, `engagement`, `disposition`, `agent_timecard` or `agent_performance`. The dataset name is appended to `/contact_center/analytics/dataset/historical/` and requested with GET. Queue performance data, for example, comes from this call:

```
GET /contact_center/analytics/dataset/historical/queue_performance
```

According to the endpoint inventory in the partner-built Zoom plugin (anthropics/knowledge-work-plugins), these are the historical dataset endpoints of Reports V2 (CX Analytics).